Every Monday, the office manager of a chain of fitness studios rebuilds the same membership summary by pasting fresh figures into a file, redrawing the graphs and adjusting the commentary. By Wednesday the figures are already old.

The Motley AI plugin for Claude lets users build documents that contain text, tables and charts. These documents run on live data and stay up to date, which is the property the manager's pasted file lacks.

In her case, the summary would become a Motley document with written notes, a table of memberships and a chart, all running on the business database that her organization has connected to Motley. Using the plugin requires a Motley account, and demo data is available for trying Motley before connecting a database.